**First time building with Claude's async tools. Once the loop is over, is there anything left to do besides exit?**

Yes, two jobs remain. Async tools run slow work in the background, so calls can still be open when a Messages API loop stops. The last part of the program in Anthropic's "Build an async tool loop" tutorial handles this every time the loop stops, including after a failed request or an error during a wait.

First, it collects final results that were ready but never sent and adds them to `messages`, the conversation history. Second, for each call still running, it stops the underlying work and ends the call by putting a `failed` result in `messages`. Neither job involves a request to the API.